**Risk register: cost exposure in a Resumable Messages integration**

This register covers an application that uses Resumable Messages on Claude Platform. With this feature, a turn can pause and continue through further requests, called resuming requests. The application's own code resumes every pause.

| # | Risk | Cause | Response |
|---|---|---|---|
| 1 | A turn has no overall ceiling | `max_tokens`, `server_timeout_minutes`, and a server tool's `max_uses` each bound a single request. | Sum `usage` after every request and end the turn when the sum reaches a limit we choose. |
| 2 | The prompt cache is written again after a slow response | A 5-minute cache can expire while a long response is in progress, and the resuming request then rewrites the prompt. | Allow for repeat cache writes in estimates for long responses. |
| 3 | The prompt cache is written again after heavy output | Earlier output can put the last cache write outside prompt caching's lookback window. | Allow for repeat cache writes in turns that produce a lot of output. |
| 4 | Long context pricing begins mid-turn | Earlier output enlarges the prompt, which triggers that pricing on some models. | Check the pricing of each model we deploy. |
| 5 | A refused request is still charged | When a resuming request is refused after the API has started replaying the incomplete block (the one left unfinished at the pause), its input and any new output are payable. | Cost it at the rates for a refusal partway through the response. The refusal category makes no difference. |
| 6 | The feature is in beta | It uses the beta header `resumption-2026-10-08`. | Review our agreement with Anthropic, such as the Commercial Terms of Service, and the Beta Services section of the Service Specific Terms, since the feature is provided under both. |